`reference_id` originates with your AI security server: it is a value the server returns to Anthropic in an Inference hooks exchange. (Inference hooks are for Claude Enterprise organizations only, and the server is the HTTPS service that issues allow or deny verdicts.) A production server should store every verdict it returns along with this value. Anthropic includes it in the `inference_hooks_request_denied` activity for each denial, so joining Activity Feed denials to your own records depends on having saved it.